After a run of defective parts, a plant manager wants the write-up to contain a prevention step that he can actually implement, and he asks what such a step looks like on a shop floor.

The root-cause-capa skill in the Claude for Manufacturing plugin has a reference for the 8D, an eight-discipline problem-solving report whose seventh step, D7, is "Prevent recurrence." That reference describes D7 as "the change that means the mechanism cannot reach a part again." It gives three examples: incoming hardness verification on the material involved, a controlled-print process, and a calibration alarm that actually fires. These line up with causes the same reference discusses: a material lot harder than required, an uncontrolled shop copy of a print while two revisions circulated, and a lapsed calibration that nothing flagged. The manager can test his own D7 by asking whether the failure mechanism could still reach a part afterward.